**Our services propagate trace context with B3. The Anthropic SDK handles the `traceparent` header by itself, so we're covered, right?**

You need one more piece of configuration. The Anthropic SDK relies on your application's propagator, the OpenTelemetry component that puts trace context into outgoing headers, to write `traceparent`. The Claude API reads trace context from that W3C header. An application using B3, or any propagator other than W3C trace context, should therefore add the W3C trace context propagator alongside it.

Sampling is inherited from your setup as well. The sampled flag in the header follows your application's sampler, and when the flag is off, the API skips the request's span and the spans under it.